Planning, decision-making and refinement, not code generation, are now the bottleneck in software work, in the view of Asana Chief Product Officer Arnab Bose, as Anthropic reported on September 29, 2026. Asana's own experience was slipping releases and cycle times once automatically generated changes bloated its engineering cycles. Those changes came from a pattern that has become common at software companies, in which customer feedback is collected and synthesized and coding agents convert it into pull requests: the automated coding loop.